**Can Claude Code hook into our Jira and our internal databases, or only the repo?**

It can connect to systems beyond the repository. Anthropic's "Claude Code: Foundations" webinar covers connecting Claude Code to your existing systems via MCP, the connection mechanism it names for this purpose, and it gives three examples: Jira, GitHub and internal databases. Both of the systems you mention are on that list. The webinar presents MCP connections as part of scaling from one agent to a fleet, next to choosing the right model for the job and moving to parallel agent teams.